Between flights, a drone-survey planner swaps capabilities in and out of a running conversation: a thermal-camera tool is added, a wind-lookup tool is withdrawn. Once older messages are summarized, should the planner repeat those swaps?

The answer is in the block that on-demand compaction (Claude API beta `compact-2026-09-04`) returned. If the `compaction` block has a `tool_changes` field, it records the summarized messages' net tool changes, and they carry over by themselves. Nothing should be re-declared; the planner sends the block back unmodified, with the `inline-tools-2026-09-15` header on every request that includes it.

A block without `tool_changes` carries none. The `tool_addition` and `tool_removal` blocks in the summarized messages stop applying at adoption, the first request that swaps in the block. On that request the planner re-declares them in a `role: "system"` message directly after the new `user` turn, and leaves it there.